totalVI, a scvi-tools model, requires raw integer counts for CITE-seq protein data. The scvi-tools troubleshooting guide in Anthropic's bio-research plugin warns that protein (ADT) data coming from Seurat may no longer be raw, because this Seurat call transforms raw ADT counts:

```r
NormalizeData(normalization.method = "CLR")
```

The guide lists three symptoms of CLR-normalized protein data: values that are not integers, values that include negative numbers, and model training that produces poor results.